**When did the Claude Code SDK get sessions, cancellation and custom tools?**

*I evaluated the Claude Code SDK in early August 2025 and recall missing sessions, a way to cancel requests, and my own tools. Did those get added?*

They were added later that month, in three releases. Version 1.0.77 (August 14, 2025) brought session support and permission denial tracking. Two days later, 1.0.82 (August 16, 2025) added request cancellation and a new `additionalDirectories` option to search custom paths. Version 1.0.94 (August 27, 2025) then added custom tools as callbacks. If you return to it now, look for a different name: the Claude Code SDK became the Claude Agent SDK in 2.0.0 (September 29, 2025).